"Their Pitch" is a section of the battlecard format in the competitive-brief skill of Anthropic's marketing plugin. A battlecard is a one-page reference about a competitor for sales and marketing teams, and this section captures the competitor's own presentation of itself. It holds three items: how the competitor describes itself, its primary tagline, and its top 3 claimed differentiators.